`anthropic-priority-input-tokens-limit` and `anthropic-priority-output-tokens-limit` are Claude API response headers for Priority Tier only. They give the maximum Priority Tier input tokens and output tokens allowed within any rate limit period. `anthropic-priority-input-tokens-remaining` and `anthropic-priority-output-tokens-remaining` show what is left before rate limiting, rounded to the nearest thousand. `anthropic-priority-input-tokens-reset` and `anthropic-priority-output-tokens-reset` show, in RFC 3339 format, when each limit is fully replenished.